**I thought Opus would be the safe default that shows up everywhere for Enterprise Frontier Safeguards on customer traffic. Isn't it?**

No, the common denominator is Claude Fable. Four platforms name their supported models for Enterprise Frontier Safeguards (EFS) on customer traffic: the Claude API, Amazon Bedrock (bedrock-runtime), Claude Models on Google Cloud (Anthropic managed) and Claude Models on Google Cloud (Google managed). Claude Fable 5.2, Claude Fable 5.1 and Claude Fable 5 appear on all four, and no other family does. Opus is named on just two of them, the Claude API and the Anthropic managed offering. The fifth platform, Claude Platform on AWS, says "All models" without naming any. Support is in beta on the Messages API throughout.